Passing the final quiz in Claude Academy's "AI Fluency for students" course results in a new item being placed in the learner's account. That item is the course's completion badge. A student wondering what they receive for finishing the course, or when it arrives, should know that the badge is added after a passing quiz score, meaning 80% or above.